An investor doubts that small-business owners would hand software anything beyond small payments and a few invoices. Qonto's reported experience, described in Anthropic's case study, runs against that doubt. Customers delegated transfers as large as €100,000 to Qonto's Claude-powered AI agents, with the final approval always the customer's by design. One customer's 500-plus monthly invoices were generated in a single batch. Qonto also saw a pattern across users: they never had to learn the platform first. Before the agents, using Qonto meant finding the right action at the right time and then doing the work manually. Allison Pianpanya, Staff Product Marketing Manager for Qonto's AI Lab, said that this onboarding barrier "is disappearing entirely."